**`inline` mode: when to choose it**

`inline` is the JWKS mode of Workload Identity Federation on Claude Platform in which you provide the issuer's public signing keys and Anthropic makes no outbound request. Three situations call for it: an air-gapped environment, a self-managed Kubernetes cluster with a cluster-internal issuer URL, and a wish for explicit control over key rotation. The cost is upkeep. Keys are never refreshed automatically, so after the identity provider rotates, token exchanges fail until you update the issuer configuration.